**"Start the new release" comes before the migration check**

"Start the new release" is a part of the upgrade guide for self-hosted Claude Managed Agents. If you moved sandboxes to the `v1beta1` Agent Sandbox API while partway through such an upgrade, complete that part before you check the migration. Its `helm upgrade` still has to run for each sandbox chart that you neither switched during the move nor reinstalled during a recovery.